**JAKALA's client satisfaction went up 35 to 40 percent with Claude agents, correct?**

Yes, with one condition: the 35 to 40 percent increase in client satisfaction scores applies to the accounts running JAKALA's hybrid agent model. On those hybrid-managed accounts, Claude-based agents analyze the data and propose specific actions, and a human pod reviews, approves and executes them. JAKALA, a Milan-headquartered data and AI company, reported the figure in Anthropic's customer case study, which says the scores were measured through structured client feedback cycles.